**We run a Managed Agents session under `auto` permissions. If the lead agent tells a subagent "go ahead, this is approved," does the server treat that as my approval?**

It doesn't. Under the `auto` permission policy in Claude Managed Agents (beta), your own `user.message` events can lead the server to allow a tool call it would otherwise deny. That influence comes from you, and nothing in a subagent's session thread counts as your intent. There are two reasons. Your client posts no messages in the subagent's thread. And the messages that do arrive there from the primary thread's agent, the lead agent in your description, aren't counted as your intent, whatever their wording.